Perseus Vault is described in its Claude marketplace listing as fully local. The listing backs that label with three claims about the memory plugin: it never phones home, it has no telemetry, and it is air-gapped by default. These are the listing's own statements about how Perseus Vault, which gives Claude durable memory across sessions, operates.